An operations assistant keeps the shared drive for a research team, and it has filled with spreadsheets called "model final" and "model final v2". He wants to know what name to expect when Claude saves a new forecast workbook.

Task 2 (Financial Modeling) of the initiating-coverage skill, in Anthropic's GitHub repository anthropics/financial-services, tells Claude to save the financial model under a fixed naming convention:

```
[Company]_Financial_Model_[Date].xlsx
```

The company name comes first, then the words `Financial_Model`, then the date, all joined by underscores, with the Excel extension `.xlsx`. The skill's illustrative example is:

```
Tesla_Financial_Model_2024-10-27.xlsx
```

In that example the date is written as year, month and day. A name built this way shows him which company the model covers and what date it carries without opening the file.